**Do I need both scopes to pull attestation activity?**

*I was told that my key has to carry `read:compliance_activities` and `read:org_audit` together before it can read Security posture events. True?*

No, one scope is enough. Reading Security posture events from the Claude Platform Activity Feed takes a Compliance Access Key with either `read:compliance_activities` or `read:org_audit`. Two other conditions apply: the key has to cover the organization whose events you want, and the Compliance API has to be enabled first.

Enable it early, because attestation changes made while the Compliance API is off are never added to the Activity Feed afterward.